**Beginner question. When I read about a Claude feature, how do I tell whether it works with Bedrock's InvokeModel and Converse APIs? I never see those names in the platform list.**

Look for the endpoint's name instead of the API names. Find the feature in the Features overview, open its page, and read the Availability section. The entry you want is labeled "Amazon Bedrock (`bedrock-runtime`)", since `bedrock-runtime` is the endpoint that serves `InvokeModel` and `Converse`. That entry shows whether the feature works there.

Be careful not to confuse it with `bedrock-mantle`, a separate Bedrock endpoint that uses the Messages API at `/anthropic/v1/messages`. For some features, such as the browser use tool and mid-conversation system messages, the `bedrock-runtime` entry also lists the models that qualify.